**What archiving a session does to its workflow runs**

Archiving a Claude Managed Agents (beta) session finishes its workflow runs, the server-side executions of multi-agent programs that the agent wrote, and it does so whether a run is working or paused. The same is true when the agent stops a run. A working run also finishes when its program completes, when it fails, or when it outlives its lifetime. In each case the run moves, from running or from idle, into the ended state.